A deputy general counsel inherits a colleague's draft letter with nine legal authorities in it and cannot tell which were looked up and which came from somewhere less solid.

If the draft came from the `/demand-draft` skill in Anthropic's litigation-legal plugin (claude-for-legal GitHub repository), each citation carries a tag showing its origin:

- `[Westlaw]`, `[CourtListener]`, `[Trellis]`, `[Descrybe]` or the specific MCP tool name marks a citation retrieved through a legal research connector.
- `[web search — verify]` marks one surfaced by web search.
- `[model knowledge — verify]` marks one the model recalled from training data.
- `[user provided]` marks one supplied in the intake or in the seed doc, the house document that serves as a template.

The skill tags every citation this way so the signer can see quickly which to verify. Every citation still counts as unverified until a human runs it through a citator.